A business owner who phones a prospect about an event that never happened loses credibility on that first call and will never trust the tool that produced the list again. That is the reasoning behind an instruction to Claude in lead-finder, a skill in Anthropic's Small Business plugin: "Never invent a signal." Under the same rule, each signal has to state when it happened and where the information came from. A dated permit filing cited to county records justifies a call this week, whereas the unsupported word "Expanding" counts only as rumor.